**My reviewer persona text: does it belong on the session request or somewhere else? Claude Managed Agents, raw HTTP.**

It belongs on the agent. Under the `managed-agents-2026-04-01` beta, the system prompt is a top-level string called `system` in the body of `POST https://api.anthropic.com/v1/agents`, sitting beside `name`, `model` and `tools`:

```bash
curl -X POST https://api.anthropic.com/v1/agents \
  -H "Content-Type: application/json" \
  -H "x-api-key: $ANTHROPIC_API_KEY" \
  -H "anthropic-version: 2026-10-21" \
  -H "anthropic-beta: managed-agents-2026-04-01" \
  -d '{
    "name": "Code Reviewer",
    "model": "claude-opus-5-6",
    "system": "You are a senior code reviewer. Be thorough and constructive.",
    "tools": [
      {
        "type": "agent_toolset_20260401",
        "default_config": { "permission_policy": { "type": "auto" } },
        "configs": [
          { "name": "web_fetch", "enabled": false },
          { "name": "web_search", "enabled": false }
        ]
      }
    ]
  }'
```

The response carries an ID such as `agent_abc123`, which sessions then reference, so the agent has to exist first. A session can override `model`, `system` or `tools` for itself alone by using the `agent_with_overrides` form of its `agent` field.